**Q: Long citations clutter a table. I assume /alts-brief lets Claude trim them down to just a platform name, or drop them, to keep things tidy?**

It doesn't. Under the /alts-brief skill in Anthropic's Claude for Financial Advisors plugin, a citation that a platform read returned after a value stays beside that figure, or in a numbered note under the table that the figure points to. It is never dropped or moved to another figure, so the advisor or a reviewer can check the number against the platform that gave it.

The citation always names the platform and keeps its citation id and page. Claude is told to carry it in the form the read gave it and to add the platform's name where that form lacks it. Only the document's name may be shortened.